**The Zoom Plugin for Claude and its two modes**

The Zoom Plugin is a partner-built Claude plugin kept in the `partner-built/zoom-plugin` directory of Anthropic's knowledge-work-plugins repository on GitHub. Its subject is Zoom integrations: planning them, building them, and debugging them. The plugin helps a developer pick the right Zoom surface (the Zoom product or interface an integration is built on, such as the Meeting SDK or the REST API), shape the implementation, debug failures, and reach the right Zoom reference material.

The plugin runs in one of two modes. In standalone mode, Claude relies on the Zoom skills and reference material that ship with the plugin. In supercharged mode, Claude can also use the bundled Zoom MCP (Model Context Protocol) servers, which are defined in the plugin's `.mcp.json` file and provide live tool access. The plugin calls these servers connectors, and it bundles three of them: `zoom-mcp`, `zoom-docs-mcp`, and `zoom-whiteboard-mcp`.

Standalone mode covers design and diagnosis. With no connector active, the plugin can still choose a Zoom surface for a new integration and plan SDK, REST API, webhook, OAuth, and MCP implementations. It can weigh the Meeting SDK, the Video SDK, Zoom Apps, and the REST API against one another. It can debug mistakes in architecture, auth, event delivery, and integration. It can also draw on the Zoom reference library bundled in the `skills/` folder. Supercharged mode keeps the bundled skills and references and places the three MCP servers alongside them.